**When every feature in a workload has to be ZDR eligible**

If a workload is bound to zero data retention (ZDR), each Claude Platform feature it relies on needs its own eligibility check. The feature that connects a workspace to privately hosted Model Context Protocol servers fails that check: MCP tunnels, in research preview, are marked "Not eligible" for ZDR. A developer who wants to know where tunnel data travels, and which subprocessor is involved, finds that description under the Security model heading of the page titled MCP tunnels on Claude Platform.